How many packages does it take to install the beta SDK client for Claude Models on Google Cloud (Anthropic managed)? For Ruby and PHP, the install command names two:

```bash
gem install anthropic googleauth                # Ruby
composer require anthropic-ai/sdk google/auth   # PHP
```

For C# and Go, it names one:

```bash
dotnet add package Anthropic.GoogleCloud                        # C#
go get github.com/anthropics/anthropic-sdk-go/v2/googlecloud    # Go
```

These commands provide `Anthropic::GoogleCloudClient` in Ruby, `Anthropic\GoogleCloud\Client` in PHP, `AnthropicGoogleCloudClient` in C# and `googlecloud.NewClient()` in Go.